`ant auth login` signs you in at a terminal and saves the login in a profile, which is a named configuration file. The Anthropic Terraform provider (beta) uses that profile to authenticate. If the shell exports `ANTHROPIC_API_KEY` or `ANTHROPIC_AUTH_TOKEN`, that variable overrides the login, so remove it with `unset`:

```bash
unset ANTHROPIC_API_KEY
unset ANTHROPIC_AUTH_TOKEN
ant auth login
```